**Design note: signals a Claude API client must recognize**

This note describes a client that both streams responses and offers tools to Claude. The meanings below match the reference answers in the evaluation set of the Claude Cookbook's Retrieval Augmented Generation guide, dated July 2, 2024.

| Signal | Where it appears | Meaning |
|---|---|---|
| `text_delta` | Inside a `content_block_delta` streaming event | One of two delta types |
| `input_json_delta` | Inside a `content_block_delta` streaming event | The other delta type |
| `overloaded_error` | Error event in a stream | High usage |
| HTTP 529 | Non-streaming response | The same overload condition |
| "tool_use" | `stop_reason` of a response | Claude wants a tool run |

**Deltas.** A delta is an incremental update to a content block. Because a `content_block_delta` may hold either `text_delta` or `input_json_delta`, the event handler has a branch for each.

**Overload.** During periods of high usage, a stream can emit `overloaded_error`, while a request made without streaming would see status 529. The client routes both to one handler, since they correspond to each other.

**Tool requests.** A `stop_reason` of "tool_use" shows that Claude judged a tool necessary for the query and built a tool use request. Responsibility then passes to the client, which pulls out the tool name and input, runs the tool code itself, and replies with a new message containing a `tool_result` content block. The client therefore keeps a mapping from tool names to local functions and treats "tool_use" as a step in the middle of an exchange, with another message to Claude still to be sent.